**Which instructions to use when a tunnel task has none for your tool**

An operator may reach a Claude Enterprise MCP tunnel task that says nothing about the Kubernetes tool in use. If that tool is Argo CD, `kubectl apply` or Kustomize, the gap has a standard answer. Steps written for the specific tool are used where they exist, and in every other place, barring a step that directs otherwise, the fallback is the set of instructions written for Helm.